"AI champions" is the internal name DoorDash was using for people it was identifying in each domain, such as sales, marketing, operations and support. Co-founder and CTO Andy Fang told Boris Cherny on Office Hours that the company looked for those who organically became prolific with AI tools. A champion is asked to name the big pain points in their domain, then either streamline that workflow using agents or make coworkers more streamlined through a shared set of skills.